**Four values for a marketplace default, and no way to clear it**

`auto_install`, `available`, `not_available` and `required` are the choices for a plugin marketplace's default installation setting in the Claude API. An organization that has set a default may switch it to another of these values, but it cannot go back to having none. The value, of type `PluginInstallationPreference`, travels in the request body of Update Plugin Marketplace as `default_installation_preference`. This is a Plugins API method for Claude Enterprise organizations only, unavailable to Claude Platform (Claude Console) organizations or where HIPAA readiness is enabled.

```json
{"default_installation_preference": "required"}
```